**Since the claude-quickstarts self-hosted sandboxes for Claude Managed Agents define the environment as a file, I never have to open the Console anymore, correct?**

Not quite. One Console step went away and another remains. In the anthropics/claude-quickstarts self-hosted sandboxes examples, you no longer create the environment by hand in the Console, as the older claude-cookbooks version had you do. The environment, like the agent, is now a file created with `ant apply`.

The environment key is a separate matter: you still mint it in the Console. So setting up a self-hosted environment, the work queue from which your own compute claims sessions, involves `ant apply` for the environment itself and the Console for its key.